`sources.reply_mode.slack_workspace` is a nested schema in the `anthropic_beta_claude_tag_slack_workspace` resource, which the Anthropic Terraform provider (public beta software) uses for a Slack workspace that an organization has connected. The schema lists one attribute, `slack_workspace_id`. It is a read-only String containing the workspace's identifier, and that identifier starts with `slws_`.